**Paths built at run time are invisible to Claude Code's submodule check**

A path that a script assembles during execution gives Claude Code no way to learn that a plugin depends on a git submodule. This matters in v2.1.295 or later for a plugin that sits at the marketplace root, the directory holding `.claude-plugin/`, and runs a file from a submodule. Spell the location out literally, for example `${CLAUDE_PLUGIN_ROOT}/vendor/tool/run.sh`, in the place Claude Code reads it from, which is the plugin's hook or server configuration.